**Runbook: a user says Claude wrote something that the export does not show**

Use this procedure when a document from a claude.ai chat is absent from data pulled with the Compliance API. It assumes a Claude Enterprise organization and a Compliance Access Key that has `read:compliance_user_data`.

1. **Fetch the day in question.** Get chat messages sorts `chat_messages` by `created_at`. Bound the window and choose a direction with `order`, which takes `asc` or `desc`:

```bash
curl --fail-with-body -sS -G \
  "https://api.anthropic.com/v1/compliance/apps/chats/claude_chat_01H5CWunD7RpVJ5bHa8RCkja/messages" \
  -H "x-api-key: $ANTHROPIC_COMPLIANCE_ACCESS_KEY" \
  -H "anthropic-version: 2026-10-21" \
  --data-urlencode "created_at.gte=2026-04-10T00:00:00Z" \
  --data-urlencode "created_at.lt=2026-04-11T00:00:00Z" \
  --data-urlencode "order=asc"
```

The suffixes `gt`, `gte`, `lt` and `lte` are all accepted, on `updated_at.*` as well as `created_at.*`.

2. **Look in `artifacts`, knowing that it has gaps.** This array lists versioned documents that the assistant produced or updated, with two exceptions covered in the next steps.

3. **If the item was a Research report, read `content`.** A report from Claude's Research feature can be left out of `artifacts`, and its text then appears in the message's content.

4. **If it may be a code artifact, change endpoints.** Code artifacts carry `cart_` IDs and are excluded from `artifacts`. List code artifacts returns them, without stating which chat produced each one, so a result there does not confirm a link to the chat that you fetched.

5. **Retrieve what you found.** Note which array or list supplied the ID and use the endpoint that matches that origin. Pass the ID through as an opaque string for both content and metadata calls. How an ID starts is relevant only when you delete files that Claude gave a user, which this runbook does not do.